**Q: I'm filling in the redirect address for my MCP server's OAuth setup, and I was told I need just one for Claude, no matter which surface the user connects from. Did I hear that correctly?**

Yes, one address covers it. The auth reference in the `build-mcp-server` skill, from Anthropic's mcp-server-dev plugin, lists a single OAuth callback URL that Claude's MCP client uses on all surfaces:

```
https://claude.ai/api/mcp/auth_callback
```

Because the callback URL is the same everywhere, an MCP (Model Context Protocol) server does not need a different Claude callback address for each surface.